**Q: How many tries to reach a missing participant, and over how long, in Anthropic's clinical-trial-protocol skill?**

At least 3 documented attempts, made via different methods, over at least 2-4 weeks. That is the minimum that the clinical-trial-protocol skill in Anthropic's anthropics/healthcare repository specifies for its lost-to-follow-up procedures, which apply to a participant who fails to return for scheduled study visits. Each attempt has to be written into the study records with four details: the date, the time, the method and the outcome. Because the attempts must use different methods, a site might combine phone calls, certified mail and a check of medical records for recent visits, all of which are on the skill's list of contact methods.